**Q: I want to change what counts as escalation-worthy in the commercial-legal plugin. I figure the thresholds are written into the escalation-flagger SKILL.md, so that's the file to edit?**

That's the wrong file. In the commercial-legal plugin from Anthropic's claude-for-legal repository, the calibration for what warrants escalation lives in the practice profile, `~/.claude/plugins/config/claude-for-legal/commercial-legal/CLAUDE.md`, and not in the escalation-flagger skill. The skill directs Claude to consult three things in the team's playbook there: its stated position on the term, its fallbacks, and its "automatic escalation regardless of dollar value" list. Thresholds are adjusted by the attorney in that playbook.